**If a Claude for Manufacturing skill can't tell whether a figure is real or comes from broken data, is it supposed to go with the more likely reading?**

No. The core rule in the plugin's shared file `absent-is-not-zero.md` tells skills not to pick in that situation. It reads: "Before reporting any figure, ask what would make it look like this if the plant were fine, and what would make it look like this if the data were broken. If you cannot tell the two apart, say so instead of picking one." So each figure gets two questions before it is reported, one assuming a healthy plant and one assuming broken data. When both explanations fit and nothing separates them, the skill is told to report that uncertainty.